**When a GitHub workflow running Claude needs an API key**

Whether a workflow needs a Claude API key depends on how it reaches the model. Through Bedrock, Agent Platform, or Foundry, no such key is needed. Through an LLM gateway, the credential belongs in the `env` block of the step. Through the Claude API, an OAuth token in `claude_code_oauth_token` or workload identity federation can stand in for a key. If you call the Claude API with neither of those, the Claude Code GitHub Action requires its `anthropic_api_key` input:

```yaml
anthropic_api_key: ${{ secrets.ANTHROPIC_API_KEY }}
```